A developer has trimmed seconds from a ticket-tagging service that calls the Claude API. Her quality check so far is reading a handful of tags by eye, and the project has nothing that scores its answers.

What it lacks is an eval, a check that shows whether answer quality held after a change. Where a project has none, this command builds one:

```
/claude-api build-eval
```

The eval matters because a latency change counts as a win only when the eval shows quality held and a measurement shows the wait fell, on that workload. The rule covers caching, streaming and limits too. Until an eval exists, her changes are proposals and her timings carry the label "quality not checked". After building it, she can check the faster version's tagging quality against the current setup and time both within one run.